A developer who maintains a code review bot is swapping the Amazon S3 bucket that its Claude Platform workspace writes to. His habit with storage migrations is to disconnect the old target, confirm that nothing references it, and then plug in the new one.

That order is wrong for customer-owned storage with Enterprise Frontier Safeguards (EFS), the beta feature that sends a workspace's Sealed Safety Data to a bucket the customer owns. If the old bucket is taken off the workspace first, new Sealed Safety Data can go to Anthropic-managed storage.

The switch is a direct replacement. After creating and connecting the new bucket, he opens the workspace in the Claude Console, selects the new bucket under **Sealed Safety Data storage** while the old one is still set, and saves. If **Safety Case and Transcript storage** uses the old bucket too, he selects the new bucket there before saving.